For a trivia-night question writer built in Python, a developer keeps a test harness with its own trace destination. He wants Claude calls from the harness to land there, with the full prompt and answer visible, so he can spot repeated questions.

One constructor argument in the Anthropic Python SDK covers both needs:

```python
client = Anthropic(
    open_telemetry={"tracer_provider": provider, "traces": {"content_mode": "content"}}
)
```

Here `provider` is his OpenTelemetry tracer provider, the object that creates spans (trace records) and passes them to an exporter. The `tracer_provider` key directs the SDK's spans to it. Setting `content_mode` to `content` records prompts and responses, which the default `metadata_only` mode leaves out.

There is a side effect: supplying `open_telemetry` overrides all `ANTHROPIC_OPEN_TELEMETRY*` environment variables. Keys that he omits take their defaults, whatever the environment says.